# From staging to production: planning two projects on Claude Models on Google Cloud (Anthropic managed)

A team plans to call Claude Models on Google Cloud (Anthropic managed) from a staging project now and from a production project later. Setup has four steps, and the later project repeats only the last three.

| Step | Staging (first project) | Production (added project) |
| --- | --- | --- |
| 1. Subscribe in Google Cloud Marketplace | Yes | Skipped |
| 2. Enable the two required services | Yes | Yes |
| 3. Set up the Anthropic organization | Yes | Yes |
| 4. Open the Claude Console | Yes | Yes |

**Staging.** The team opens https://console.cloud.google.com/marketplace, finds the **Claude Models on Google Cloud (Anthropic managed)** listing, clicks **Subscribe**, and completes the purchase. Back on the listing, **Manage on Console** takes them to the Claude page in the Google Cloud console.

**Production.** This time the team can go straight to the Claude page at https://console.cloud.google.com/agent-platform/claude-platform. They select the production project and then **Anthropic managed**. That page supports each remaining step: it can enable `claude.googleapis.com` and `anthropic-managed-claude.cloudpartnerservices.goog`, its **Activate** button starts the Anthropic organization setup, and it offers **Open Claude Console** once the organization is active.

**The deliverable from step 4.** While in the Claude Console, the person doing setup finds the workspace ID and copies it. Everyone who calls Claude Models on Google Cloud (Anthropic managed) needs that ID, so the plan treats step 4 as finished only when developers have received it.